**Where in Claude Desktop do I point the app at Amazon Bedrock?**

*I'm the IT admin setting up Claude Desktop on 3P for our company, and our models run in Amazon Bedrock. I've installed the app on a test laptop. Where do I enter the AWS settings?*

Use the in-app configuration window on that evaluation device. Claude Desktop on 3P, the app deployed with a third-party inference provider, opens the window from **Developer > Configure Third-Party Inference…**. From there:

1. Go to the **Connection** section and choose **Bedrock** as the **Inference provider**.
2. Complete the connection fields in the **Bedrock credentials** card.

Which fields appear in that card depends on the **Credential kind** you select, such as **Static API key** or **Interactive sign-in**. Pick your authentication approach first, then enter its values.